Priya runs search for an engineering team's internal code assistant. Her manager wants proof that any retrieval upgrade is worth the effort, but she has no reference numbers for a plain setup.

The Claude Cookbook guide "Enhancing RAG with contextual retrieval" (published September 13, 2024) sets such a benchmark. Its baseline retrieval-augmented generation (RAG) system embedded chunks with Voyage AI's `voyage-2` model and ranked them by cosine similarity. It was tested on 248 queries over a dataset of 9 codebases. The metric, Pass@k, checks whether the correct "golden" chunk appears in the first k results.

The baseline scored:

- Pass@5: 80.92%
- Pass@10: 87.15%
- Pass@20: 90.06%

The guide measures its contextual retrieval improvements against these figures. They belong to that codebase dataset, so Priya should follow the same method and record her own baseline before changing her pipeline.